**Q: I figure plain `ping` and `curl` are enough for a first check that my machine can reach Zoom before I blame the Windows Meeting SDK. True?**

Yes, those are the tools that the Zoom plugin's troubleshooting guide uses. It tests DNS resolution with `ping` and HTTPS connectivity with `curl`, each against two hosts:

```bash
# Test DNS resolution
ping zoom.us
ping us01web.zoom.us

# Test HTTPS connectivity
curl https://zoom.us
curl https://us01web.zoom.us
```

If your network requires a proxy, the guide places its settings in `InitParam`, next to the web domain. It leaves the proxy line as a commented placeholder:

```cpp
InitParam initParam;
initParam.strWebDomain = L"https://zoom.us";
// Add proxy settings if needed
// initParam.proxy = ...; 
```